**Customized-deployment steps: the triggers**

Customized-deployment steps supplement the standard preparation for a self-hosted Claude Managed Agents upgrade, and what triggers them depends on the platform.

- **Kubernetes:** the egress gateway, your own sandbox image, the Files API, or a separate database role for migrations.
- **Docker Compose:** agent identity, or a separate database role for migrations.

Using any single item from your platform's list is enough to require them.